**`/scroll-speed`, transcript keys and a VS Code shortcut (Claude Code 2.1.139)**

`/scroll-speed` is a Claude Code command, added in 2.1.139, that tunes mouse wheel scroll speed with a live preview. Transcript view gained navigation keys in the same release:

```
?      keyboard shortcuts
{ }    jump between user prompts
v      toggle the shortcut panel
```

In VS Code, pressing Cmd/Ctrl+Shift+T reopens the most recently closed session tab. That shortcut is configurable via `claudeCode.enableReopenClosedSessionShortcut`.